School timetable coordinators will use a new chat tool to analyze enrollment spreadsheets, and they have made one request: let us approve each shell command before the assistant executes it. The developer also needs a list of past conversations and a tidy display of tool activity.

All three pieces appear in the assistant-ui quickstart for Claude Managed Agents (beta), found at `managed-agents/assistant-ui` in the `anthropics/claude-quickstarts` repository. The app is a spreadsheet analyst in a chat assembled from assistant-ui primitives.

- **Past conversations:** sessions, the running agent instances, serve as the thread list.
- **Display:** a single reducer converts the session event log into messages and tool cards.
- **Approval:** every bash command shows an inline Allow/Deny gate before it runs.

Since the quickstart is a complete, runnable application, the developer can try the gate first and then adapt the analyst to enrollment data.